**`usage.output_tokens_details.thinking_tokens`**

`usage.output_tokens_details.thinking_tokens` reports how many of a Claude API reply's output tokens were thinking tokens. The count is a part of `usage.output_tokens`, the reply's output total. The Claude Cookbook's latency optimization notebook does not assume that `output_tokens_details` is present: its Python code fetches it with `getattr` and a `None` default, and records zero thinking tokens when it is absent.

```python
usage = message.usage
details = getattr(usage, "output_tokens_details", None)
thinking_tokens = details.thinking_tokens if details else 0
```